**Q: If my scheduled Claude Code task hits something ambiguous, it'll just ask me what I meant, right?**

It won't. A scheduled task in Claude Code runs autonomously, so it has no way to ask clarifying questions. Whatever you would have explained in a follow-up has to be in the prompt from the start. Spell out two things: what a successful run looks like, and what should be done with the results.

Here is a prompt that does both:

```text
Review open PRs labeled `needs-review`, leave inline comments on any issues, and post a summary in the `#eng-reviews` Slack channel.
```

It says which PRs to review, what to do about issues, and where the summary goes.